**Q: Got "Unknown or expired state" while installing the Linear × Claude Managed Agents bridge. Meaning?**

The server didn't recognize the `state` value on the OAuth callback. The bridge's OAuth flow uses a single-use `state` that expires after 10 minutes, so a callback succeeds only if this server started the flow. A value that has already been used or has passed the 10-minute limit won't be accepted. Restarting the server also forgets any pending states, so a restart in the middle of an install has the same effect. The fix in the quickstart's setup guide is to start again at `/oauth/authorize`.